**Q: When I ask Claude to set up or debug the Linear × Claude Managed Agents quickstart, how is it supposed to get the SDK field names right?**

The quickstart's CLAUDE.md, the project instruction file in `managed-agents/linear` of anthropics/claude-quickstarts, tells Claude to invoke the `/claude-api` skill first whenever a user asks to set the bridge up, get it working, or debug it. That skill loads the full Managed Agents API reference, covering agents, sessions, environments, events, webhooks, outcomes, multiagent, vaults and memory stores. Claude is told to treat it as the source of truth for any SDK call it writes or edits, and the file says plainly, "Don't guess field names." Exact shapes are to be pulled from the skill's `shared/managed-agents-*.md` docs.